`earnings.txt` is the file that Claude is told to consult for forward guidance and earnings per share (EPS) when filling in the Company Header of the S&P Global plugin's Sales/BD (business development) tear sheet. It is stored at `/tmp/tear-sheet/earnings.txt` and holds the results of Query 2, the strategy and earnings query. Because those two kinds of data arrive through Query 2, the skill says the header should not be populated from `company-profile.txt` alone.